Which revision of a subagent a Claude Managed Agents coordinator (beta) uses depends on how the entry in `subagents.predefined_agents` is written. To refer to the latest version of a stored agent, give only its ID as a string, such as `"agent_abc123"`. To fix on whatever is newest at the moment the coordinator is saved, write the object form `{"type": "agent", "id": ...}` with no version. To hold a specific revision, for example 4, add `"version": 4` to that object, which is called an agent reference.